**Q: I'm revising a skill on a feature branch and want to try it before merging. Which version of the repo does Managed Agents take skills from?**

It takes them from whatever is checked out. In Claude Managed Agents (beta), the `github_repository` session resource has a `checkout` field (`Checkout` in C# and Go) that selects a branch or a commit, and discovered skills match that state. When the resource doesn't set one, the repository's default branch is used. To test your revision, create a session whose resource sets `checkout` to your feature branch, or to the specific commit. The scan of `.claude/skills` at session start then finds the skill as it exists there.